**"Which of last week's requests went on our bill?" Answering a linked customer**

An operator using Linked billing (beta) on Claude Platform can't answer this from saved Claude API responses, because none of them states whether the operator or the customer paid. Linked billing lets an operator's app charge requests to a customer's Claude organization once that customer has approved the app. The per-request record has to be made on the operator's side at send time. The requests to log are those whose `billing_policy` contains `bill_to: "user_profile"`, sent with the `user-profiles-billing-2026-10-01` beta header:

```python
billing_policy={"type": "billing_policy", "bill_to": "user_profile"}
```

That line is the argument as passed to `client.beta.messages.create` in the Python SDK.